Halfway through updating a fundraiser page from Claude, Theo, a volunteer at an animal shelter, hits something that looks like a bug in the Unbounce tools. He wants the people responsible to hear about it, and he does not want to copy his description into a separate form.

The Unbounce Landing Page Builder plugin in the Claude marketplace includes a skill named mcp-feedback for this. It records a user's feedback about the Unbounce MCP tools and sends it straight to the team through the `submit_feedback` tool, with no copy/paste. A bug like Theo's is only one accepted kind of feedback. The skill also records praise, a feature request, confusion, or anything else, so he could use it again if a tool puzzles him or he wishes it did something more.